**Ten seconds, one minute, two minutes**

Three time windows describe network activity that outlasts a pause on a self-hosted Claude Managed Agents server. Roughly 10 seconds is the period in which Git transfers passing through the server come to an end. For 1 minute, credentials can still be sent, and for 2 minutes connections can stay open; both figures belong to the egress gateway. Stopping the sandbox shortens all of them.